Smaller Claude models usually have two speed advantages on the Claude API: a shorter time to first token (TTFT), meaning the response starts sooner, and a higher output speed, meaning tokens are written faster. The lead is not guaranteed to survive a full task. It can be given back if the smaller model writes several times as many tokens, or if it needs more calls. And a model that thinks before its first output delivers its first visible output later, even though its TTFT is shorter.